**Q: Sales wants to know today whether a prospect can get Enterprise Frontier Safeguards through our Bedrock offering. Do I have to write the lookup from scratch?**

No, your Anthropic account team has a script for the lookup. The Enterprise Frontier Safeguards (EFS) eligibility check on Amazon Bedrock is the same as on Claude Platform, and the search happens on your own systems. Start by getting the ID of Anthropic's newest eligibility list with the Python SDK's beta method:

```python
client = anthropic.Anthropic()

page = client.beta.user_profiles.eligibility_lists.list(
    policy="efs_edc_20261119",
    limit=1,
)

for version in page.data:
    print(version.id, version.file.size_bytes, version.file.sha256)
```

Next, download that list and look for the prospect in it. If the company isn't listed, ask your account team.